A language-learning site generates practice sentences by sending Claude a large bulk job from Ruby. The developer's workaround for knowing when it is done is a fixed two-hour pause before fetching answers, which is sometimes too long and sometimes too short.

A Claude API Message Batch can take up to 24 hours, so asking for its state works better than guessing. In the Ruby SDK, `client.messages.batches.retrieve(batch.id)` fetches the batch, and its `processing_status` is `:ended` once processing is over. One line polls every 60 seconds until then:

```ruby
sleep 60 until client.messages.batches.retrieve(batch.id).processing_status == :ended
```

`retrieve` sits inside the loop condition, so each pass reads a fresh status. The comparison uses the Symbol `:ended`, because the string `"ended"` never matches. After the loop, `client.messages.batches.results_streaming(batch.id)` supplies the practice sentences.